Tomás is a freelance consultant who sells his own training workshops. He keeps his leads in a spreadsheet and has no customer database to link to anything. Before installing a selling assistant for Claude, he wants to know whether it will be useless without such connections.

The Sales plugin from the Claude marketplace does not depend on them. Every one of its commands, including `/call-summary`, `/forecast` and `/pipeline-review`, works standalone, using web search and whatever input the user provides. Tomás can run them with his own notes and descriptions. Connections add to this baseline: the listing says that each command "gets supercharged when you connect your CRM, email, and other tools." If Tomás later adopts a CRM (customer relationship management system), he can connect it and the same commands become more capable.